**Q: Our admin says sec-default holds permission asks over installed plugins. So a user's own `PermissionRequest` hook can't answer one of those prompts anymore, right?**

It still can. Claude Code's sec-default mod stops a person's plugin from loosening the verdict on `tool.check`, but a held ask remains an ask. Whatever answers asks for that person answers this one too, and that includes a classic `PermissionRequest` hook of theirs. The control for those hooks is a different setting, `allowManagedHooksOnly`. There is a second limit to keep in mind: the hold applies only where sec-default is seated, and it does not reach a session in which the mod is not seated.